T. Rowe Price's work with Claude, expanded in an announcement with Anthropic on September 10, 2026, is one part of the investment firm's broader AI efforts. Those efforts include training, talent development and responsible-use guidance. Their purpose is to help the firm's associates build confidence using AI while keeping human judgment and client focus front and center.